`StreamEvents` is the Go SDK method that streams events in Managed Agents (beta). It is called as `client.Beta.Sessions.Events.StreamEvents` for a session's events and as `client.Beta.Sessions.Threads.Events.StreamEvents` for a session thread's events. The method is not named `Stream`, even though the Python and TypeScript SDKs call their counterpart `client.beta.sessions.events.stream`.